**I just joined an on-call channel that uses oncall-kit. Is there somewhere I can see everything Claude runs on a schedule?**

Look for a channel canvas titled "Standing work in this channel", or a pinned message with that title where canvases aren't available. The `oncall-setup` skill in Anthropic's oncall-kit calls this the routine registry and has Claude create or update it after the routines are pasted in. For every routine it lists the name, the schedule, a one-line purpose, live-or-shadow status and the last-changed date. Claude is told to keep the registry current whenever standing work changes, so that anyone who joins the channel can see at a glance what is running.